**What's the minimum an Agent Skill directory needs, and are nested folders allowed as it grows?**

A lone `SKILL.md` is enough, and subdirectories are fine. Here are four layouts, from smallest to nested:

```text
skills/nda-review/
  SKILL.md
skills/bigquery/
  SKILL.md
  datasources.md
  rules.md
skills/pdf/
  SKILL.md
  forms.md
  reference.md
  extract_fields.py
skills/docx/
  SKILL.md
  ooxml/
    spec.md
    editing.md
```

`nda-review` consists of a single file. `bigquery` adds two Markdown references, and `pdf` mixes references with a Python script. `docx` groups its format-specific files in an `ooxml/` subdirectory. You can collect code the same way, for instance in a `scripts/` folder that holds `fill_form.py`. Start with the one file and add others when the Skill needs them, referencing each from the instructions so Claude knows to open it.